**Reopening last month's trivia sessions**

A pub quiz app uses a Claude Managed Agents agent that generates question rounds with slow research tools while chatting with the host. The developer would like hosts to look back at earlier nights and asks whether old transcripts are still around or vanish when the quiz ends.

The app uses async tools, which are in beta on select models under the header `managed-agents-2026-04-01` and let the agent respond while tool calls run. Sessions are stateful resources, and transcripts persist until you delete them. Last month's transcripts remain unless the app has removed them, and clearing out old ones is the app's job.

Async tools in Claude Managed Agents are also not eligible for zero data retention (ZDR). The exception is self-hosted Managed Agents under Legacy ZDR.